**Tool search tool: on-demand loading**

Tool search is the Claude API's tool for loading tools on demand without breaking the prompt cache. A conversation can begin with a small set of always-loaded tools, which are cached, while the remaining tools are deferred. As Claude discovers the ones it needs, each arrives as a `tool_reference` block in the conversation history and the prefix stays untouched. The application keeps the same cache hit across every turn while the set of usable tools grows.